**Before our team leans on Claude Tag routines: does a scheduled job get its own access, or more access than someone typing a request? And where is it configured?**

A routine, which is Claude Tag's name for standing work that runs on a schedule, gets the same permissions as a typed request. It uses the connections of the channel it belongs to, just as Claude would if a person asked for the work by hand there.

You set the routine up in the channel where it should run, so pick that channel with its connections in mind. For example, a routine that checks an alerting dashboard needs a monitoring connection such as Datadog or PagerDuty, so it belongs in a channel that has one.